# Lookup guide: match the bulk in a Claude API request to its lever

Open a logged request from your agent and see what fills it. In most agent requests, part of the content never shapes the answer, and cutting it seldom hurts quality. Savings are not guaranteed, however, since not all of these levers reduced cost in Anthropic's measurements.

## New material entering the request (input trimming)

| What takes up the space | Lever |
| --- | --- |
| Boilerplate in pages that the agent fetched | Dynamic filtering in the web fetch tool |
| Images larger than the task requires | Image resizing, which right-sizes vision inputs |
| Long lists of tool definitions | Tool search, with the extras marked `defer_loading` |
| Raw output from many tool calls | Programmatic tool calling |
| A pasted table that Claude must compute over | Files API upload plus code execution |

## Old material that accumulates (context lifecycle)

| What takes up the space | Lever |
| --- | --- |
| Tool results that are no longer relevant | Context editing, which clears stale results |
| The full history of a long loop | Automatic compaction, governed by its threshold |

## Notes on two rows

**Tool definitions.** A definition is input on every turn for as long as it is attached, and connecting a few MCP servers can mean hundreds of them. A deferred tool's definition is loaded only when it is needed. Exempt the 3 to 5 tools that the agent uses most, so that Claude reaches them with no search step.

**Tables.** For work such as summing a column or grouping rows, don't paste the data. Upload the file through the Files API and let the model query it with code execution.